**The `_meta` field in MCP requests**

In the Model Context Protocol (MCP), version `2026-07-28`, the `_meta` field of every request carries the protocol version and the capabilities relevant to that request. Capabilities are the features and operations a client or server supports. Clients should also identify themselves in `_meta` unless they are configured not to. The field supports MCP's stateless design: each request holds everything needed to process it, and servers infer nothing from previous requests.

```json
"params": {
  "_meta": {
    "io.modelcontextprotocol/protocolVersion": "2026-07-28",
    "io.modelcontextprotocol/clientInfo": {
      "name": "example-client",
      "version": "1.0.0"
    },
    "io.modelcontextprotocol/clientCapabilities": {
      "elicitation": {}
    }
  }
}
```